**The "Share" button in Claude Data**

The "Share" button is how work made in Claude Data reaches other people. Claude Data, available on Pro, Max, Ultra, Team, and Enterprise plans, turns questions about company data into dashboards, data stories, narrated short videos, and letters. Each of these begins as private to the person who created it. To let someone else see one, the creator opens that piece of work and clicks "Share."